# Checklist for the sponsor of an MCP SEP

In the Model Context Protocol (MCP) project, a Specification Enhancement Proposal (SEP) is sponsored by a working group or by the Core Maintainers. One person acts on that group's behalf, and that person moves the SEP through most of its statuses.

**When the group agrees to sponsor**
- Confirm that the pull request is marked ready for review.
- Confirm that the `Sponsor` header names you as the person acting for the group.
- Set the status to `draft`. Review now happens in PR comments. A SEP in `draft` can still be `withdrawn`.

**When the SEP is ready for formal review**
- Check that the PR description links the sponsorship decision and the prior discussion.
- Set `in-review`.
- Make sure the WG Lead or the sponsoring Core Maintainer submits it to the SEP review queue at https://voting.modelcontextprotocol.io/p/seps.
- Expect release managers to schedule it in the release cycle's review window. You and the author may present the proposal.

**After the Core Maintainers decide**
- The decision is theirs, with three possible results: accepted, rejected, or returned to `draft` with feedback.
- Record `accepted` or `rejected` in two places, on the PR and in the SEP header.

**When the work for an accepted SEP is done**
- Verify the specification text, the reference implementation, and any required conformance test.
- Set `final`. The PR is merged after that.

**Later**
- If a newer SEP replaces this final one, set its status to `superseded`.